Every request to create a federation rule, the Workload Identity Federation (WIF) link between an issuer and a service account on Claude Platform, has to say where the rule applies. A team that starts in a single workspace names it in `workspace_id` and can extend the rule later through `/federation_rules/{rule_id}/workspaces`. A team that wants the rule in all workspaces sends `applies_to_all_workspaces: true`. A request with neither value does not meet the Admin API's requirement.